**`shopping_agent_runtime`** is the Python package at `shopping-agent/runtime-messages-api` in Anthropic's GitHub repository anthropics/commerce-agents. It implements the turn loop of the repository's shopping agent, which a business embeds in its app for customers, on the Messages API. The package's `orchestrator.py` module holds the `ShoppingAgent` class: its constructor, `stream_turn` and `update_memory`. The repository's four example APIs are host applications built around it, as `examples/demo_common/storefront.py` shows.

```python
from shopping_agent_runtime import ShoppingAgent
```